Start from the `tls.crt` that is actually deployed when your Claude Enterprise MCP tunnel install (release 3.0.0 or later) uses a server certificate you provided. Identify which certificate authority (CA) signed it, keeping in mind that an older CA may be the signer. Then move into the folder containing that CA's `ca.crt` and print its SHA-256 fingerprint with `openssl x509`:

```bash
openssl x509 -in ca.crt -noout -fingerprint -sha256 | cut -d= -f2 | tr -d : | tr A-F a-f
```